**Briefing: tools and the sandbox in the claude-quickstarts webhook-demo agent**

*Setting.* The webhook-demo agent in the anthropics/claude-quickstarts repository runs its tools in a self-hosted sandbox. Its system prompt describes this to the model, claude-opus-5-5, as "a fresh per-session sandbox on the user's own cloud provider", casts the model as a demo assistant, and gives /workspace as the working tree. The agent file, webhook-demo.md, deals with two problems that come from this arrangement, one in the configuration and one in the prompt.

*Problem one: a session that stalls.* Tools are served from inside the sandbox, by the SDK runners or by the command `ant beta:worker run`. They serve one particular toolset, and the agent is required to declare exactly that one:

```yaml
tools:
  - type: agent_toolset_20260401
```

A server-default toolset includes tools that the runner does not own. If the agent uses such a toolset, the session stalls while it waits on those tools.

*Problem two: a host with no shell.* The prompt warns the model that a shell is not always present and supplies a fallback:

```
Some hosts provide no shell. If bash reports that it is not
available, do the work with read, write, edit, glob, and grep.
```

The instruction is conditional. It applies when bash itself reports that it is unavailable, and it directs the model to five other tools: read, write, edit, glob and grep.

*Where each is handled.* The toolset requirement is met in the frontmatter, the settings block that configures the agent. The missing shell is covered by the system prompt, the text that follows the frontmatter.